**Q: I maintain an MCP implementation. If the other side declares a deprecated capability like logging, can I treat it as an error?**

No. SEP-2577, the Model Context Protocol (MCP) proposal created on 2026-04-14, deprecates Roots, Sampling and Logging, but it sets two rules for implementations that meet these capabilities during the deprecation period.

The first is mandatory: an implementation that encounters a deprecated capability, such as `ServerCapabilities.logging`, `ClientCapabilities.roots` or `ClientCapabilities.sampling`, MUST still handle it correctly. The second is a recommendation: implementations SHOULD emit a warning when deprecated capabilities are negotiated, for example in logs or in developer tooling.

In practice, you process the capability as before and tell the developer about the deprecation. Wire-level behavior does not change in this period, and existing implementations are not meant to break.